Seeing a reported break in Anthropic's Terraform provider by hand takes two shells in one directory. That directory is the workspace of the finding's stage under `-work/new/`, and when the finding names a `parts/` file, the file sits in `<stage>-parts-new/`. The second shell runs a printed `export` line followed by `terraform validate` or `terraform plan -refresh=false`, with `-destroy` when the stage is `destroy`. The `export` line comes from the first shell, which runs the `serve` form of `tfcompat` from anthropics/terraform-provider-anthropic on the new checkout:

```sh
tfcompat serve NEW
```